The infrastructure team at a drone-survey company already runs a key management service, and the developer of an internal flight-log analyzer would like the tool's data encrypted with a key from it.

Enterprise Frontier Safeguards (EFS), a beta offering on Claude Platform, supports this through a customer-managed key. There are three steps:

1. Create the key in your own key management service.
2. Register it with Anthropic under **Encryption keys**, on the Claude Console's Data retention page with **Organization** selected at the top.
3. Select it under **Encryption key** for the workspace. A key is selectable once it has been created and registered.

Read the limitations of customer-managed keys before saving, because attaching a key is permanent and turns off some features. The key is optional, and a workspace without one uses an Anthropic-managed key.